Very large compiled results can stop a Claude structured outputs request even after its schemas clear the explicit complexity check. The Claude API gives schema compilation at most 180 seconds, and a developer whose schemas run into that bound should reduce their complexity. This last safeguard, which sits behind the other complexity limits, is the compilation timeout.